A developer helping a cooking channel plan its topics has several services connected to Claude. He wants to tell at a glance which tools belong to the YouTube research service, and which of them deal with search terms and what is currently popular.

For the vidIQ connector, the naming answers the first question. Every tool in its Claude marketplace listing begins with the prefix `vidiq_`, so a listed vidIQ tool is recognizable by its name alone.

Five of the listed tools have names that refer to keywords, search, outliers and trends:

```
vidiq_keyword_research
vidiq_youtube_search
vidiq_outliers
vidiq_trending_videos
vidiq_trend_categories
```

These names correspond to the listing's description, which says vidIQ lets Claude research YouTube keywords, trends and outlier videos. Two of the five concern trends, `vidiq_trending_videos` and `vidiq_trend_categories`, and `vidiq_outliers` shares its name with the outlier videos in that description.